"What does this channel have configured right now?" Priya, a contractor tidying up a nonprofit's Slack automation, needs that answer before she lets Terraform manage a channel where Claude has been working for a while. Nobody remembers what was entered.

The Anthropic Terraform provider (public beta) documents a way to find out for its `anthropic_beta_claude_tag_slack_channel` resource: import the channel, then run a plan. That shows what the Claude Tag channel stores before anything is changed.

The order matters. If Priya applies without importing, the resource takes the channel over and clears the stored `enabled`, `instructions`, `model`, `environment_id` and `guest_policy` that `settings` leaves out, with no mention in the plan and no way to restore them. To keep a stored setting she adds it to `settings`. If the channel stored these values, for example, she would write:

```terraform
settings = {
  enabled      = true
  instructions = "Keep replies short."
}
```